Trimming a Terraform file for readability, a developer at a board-game café chain deletes the lines for settings that "never change." After the apply, the channel's custom Claude instructions are gone.

Terraform reads an omission as a request to clear. For Claude Tag, a beta for Claude Enterprise organizations, the channel and workspace resources of the `anthropics/anthropic` provider require `settings`, and an apply clears any of these five that is missing: `enabled`, `instructions`, `model`, `environment_id` and `guest_policy`. This line clears all of them:

```hcl
settings = {}
```

The channel or workspace then inherits each cleared setting, and the stored value can't be recovered. A direct API request works differently and leaves an omitted setting unchanged. One case fails instead: an apply that would clear a stored restricted runner pool's ID returns `runner_pool_restricted` and stores none of that resource's changes.